A market researcher, Elif, asks Claude to pull figures from a public website and build a comparison table. Partway through the task, Claude can't reach the site. She tests the address in her own browser, where it loads, and sends a puzzled message to IT.

Her company uses unified Claude on Claude Enterprise, where chat and Cowork are one experience and tasks run in the cloud. When Claude can't reach a website during a task, the setting for the helpdesk to check is Allow network egress. It is in Organization settings, under Capabilities > Code execution.

Allow network egress is off by default for Enterprise, so an organization that has never changed it still has it off. Network egress is also one of the areas that admins review in the check-settings stage of a unified Claude rollout.